Add or swap? The answer for an Anthropic Java SDK build depends on the goal. Connecting to a cloud platform such as Microsoft Foundry is an addition: the platform's artifact, here `anthropic-java-foundry`, joins the base `anthropic-java` dependency with a matching version number. Supplying an HTTP client written entirely by the developer is a swap, in which the base dependency gives way to `anthropic-java-core`, the artifact that holds the core logic and does not depend on OkHttp.

```kotlin
// Cloud platform: add
implementation("com.anthropic:anthropic-java:3.27.0")
implementation("com.anthropic:anthropic-java-foundry:3.27.0")
```